**When a Claude Enterprise MCP tunnel ID fix calls for "credentials for the correct tunnel," does that mean one token or several things?**

It covers two jobs. First comes a connect token: ask an Owner for one on the correct tunnel's page and store it, unless the install's token is already listed there.

Second, the correct tunnel has to trust the install's certificate authority (CA), and the steps depend on where the CA came from. If you supplied the CA or the server certificate, an Owner adds the CA when it's missing from the page, while a CA revoked there gets replaced and not added. If setup created the CA, it needs room under the tunnel maximums and a setup token on the correct tunnel.